Sophie's podcast has grown into a small production company, and she wants to turn her Claude Pro subscription into a shared plan for her editors. She signed up on her iPhone through the Apple App Store, and that detail decides the order of her steps.

Anyone who signed up for Claude Pro, Max or Ultra through the Apple App Store can't upgrade to a Team plan in place. Sophie must first cancel the iOS subscription in her Apple ID settings and only then start the Team upgrade. The automatic prorated refund for in-place upgrades of plans bought directly from Anthropic isn't her route either. App Store subscription refunds have to be requested from Apple directly, at reportaproblem.apple.com, and Apple grants them at its discretion. Claude's Support team can't access or refund App Store charges.